**Our whole engineering group has read access to the bucket we plan to use for EFS. Anything to think about before Transcripts start arriving?**

Yes: decide who should be able to read that bucket. In Enterprise Frontier Safeguards (EFS), a beta feature, a Transcript is a copy of a prompt and its response, and Anthropic writes it in a form your team can read. That differs from Sealed Safety Data, which is encrypted in Anthropic's format and unreadable to your team.

Don't assume that Transcripts are limited to requests under review, either. They might include requests that never lead to a Safety Case, which is the reason to plan the bucket's readers.